Streaming is a transport option in the Claude API: it affects how a response is delivered and is not part of the cached prefix that prompt caching matches. An application that normally streams can therefore disable it for one keep-alive, the `max_tokens: 0` request that refreshes a cache entry on models such as Claude Fable 5.2, and lose nothing. Disabling it is also required, because `stream: true` is rejected in that request.

```json
"max_tokens": 0,
"stream": false
```